Tomasz is an application security engineer. He wants to learn which flaws in his company's web app an attacker could really exploit, which means testing the app while it runs, and he wants advice on repairing them.

Chainguard Harness addresses this. Anthropic announced it on November 4, 2026 as an addition to Claude Marketplace, its catalog of partner tools and services. According to Anthropic's description, Chainguard Harness builds applications from source in an isolated microVM, a small virtual machine, and then probes the live app for exploitable vulnerabilities.

The product also covers the repair step. It helps teams fix what Claude finds, and for vulnerabilities that are reproducible it supplies custom remediation recommendations. Tomasz can find Chainguard's listing on Claude Marketplace and request to buy from it.